Medkit is a learning tool for medical residents or junior doctors. It simulates real-life patient encounters inside a gamified medical clinic. Its creator, Bedirhan Keskin, is a physician-turned-software engineer based in Istanbul, and he built it using Claude Managed Agents. The project won first place in Anthropic's virtual Built with Opus 4.7 Claude Code hackathon, whose winners were profiled on June 15, 2026.